An application already calling Claude through Converse on Amazon Bedrock (`bedrock-runtime`) can start handling PDF files and stay on Converse. One built on InvokeModel can likewise keep its current API. No migration is needed in either direction, since PDF support is available through the Converse API and the InvokeModel API alike.